**Lookup grid: model version by platform for async tools in Claude Managed Agents**

Use this grid to check whether a given Claude model is listed for async tools, the beta feature of Claude Managed Agents that lets an agent go on working and answering messages while tool calls run. The Claude API and Claude Models on Google Cloud (Anthropic managed) share one column because their lists are identical.

| Family | Claude API and Claude Models on Google Cloud (Anthropic managed) | Claude Platform on AWS |
| --- | --- | --- |
| Claude Fable | 5.2, 5.1, 5 | 5.2, 5.1, 5 |
| Claude Mythos | 5.2, 5.1, 5 | none listed |
| Claude Opus | 5.6, 5.5, 5, 4.8 | 5.6, 5.5, 5, 4.8 |
| Claude Sonnet | 5.6, 5.5, 5 | 5.6, 5.5, 5 |
| Claude Haiku | 5.5 | 5.5 |

**Reading down the middle column.** Three Fable, three Mythos, four Opus, three Sonnet and one Haiku model add up to 14.

**Reading across the rows.** Four of the five rows match from one column to the other. Only the Mythos row changes: Claude Mythos 5.2, Claude Mythos 5.1 and Claude Mythos 5 appear for the Claude API and Google Cloud, and Claude Platform on AWS has none of them.

**Reading the version numbers.** Claude Opus 4.8 stands alone as the one 4.x model, and it appears on all three platforms. Every other entry has a version number of 5 or higher.

**Reading for gaps.** Versions don't line up between families. Haiku has a single entry, Claude Haiku 5.5, so the full model name has to match, and the family name is not enough.